The `crm-autopilot` cleanup checklist, from Anthropic's small-business plugin, names its checks by HubSpot fields. Last activity is `notes_last_updated`, next step is `hs_next_step`, stage is `dealstage`, close date is `closedate`, and deal size is `amount`. The two remaining checks do not use a single field: associated contacts come from deal associations, and notes hygiene looks at the notes on the deal.